**I saw a Claude plugin called Ampolletta with a half-Italian description. What does it do, and who's behind it?**

Ampolletta is made by GLP Labs, and it appears in the Claude marketplace under the category Claude settings. Its listing sums up the purpose in one line: "Claude's usage limits always in view, in plain words". The Italian you noticed is the same tagline in a second language, placed right beside the English one: "I limiti di Claude sempre in vista, in parole semplici". So, going by its listing, the plugin is about keeping your Claude usage limits visible and describing them in everyday language.